For rate limits, one finance plugin in the Claude marketplace has a fallback already built in, and the fallback goes to Yahoo Finance. For macro data, it accesses databases from OECD and GMDB independently. Both arrangements belong to Finance Toolkit, the plugin whose listing also describes 50+ macro and fixed income indicators among the metrics that it gives AI assistants.